**Automatic approvals start judging actions differently**

Zanele, a security engineer on a third-party deployment of Claude Desktop, had added a few entries about her company's setup to Claude Code's managed settings. After an update, developers reported that the automatic safety check was deciding some actions differently.

Her entries sat in the `environment` list under `autoMode` in `managed-settings.json`. For third-party deployments, v6.6395.0 (2026-11-17) changed such a list to replace the built-in entries, as it does in a terminal, so Auto mode may judge some actions differently.

Adding `"$defaults"` to the list keeps the built-in entries:

```json
{
  "autoMode": {
    "environment": ["$defaults"]
  }
}
```

Zanele keeps her own entries in that same list alongside `"$defaults"`. Without it, Auto mode works from her entries in place of the built-in ones.